A community radio station wants a small booth script that prints what its playlist-notes helper says and exits once that helper is waiting for input. The volunteer's first attempt polls in a loop with a sleep.

The Python SDK for Claude Managed Agents (beta) can stream one session thread, the thread in which a single agent works:

```python
with client.beta.sessions.threads.events.stream(
    thread.id,
    session_id=session.id,
) as stream:
    for event in stream:
        match event.type:
            case "agent.message":
                for block in event.content:
                    if block.type == "text":
                        print(block.text, end="")
            case "session.thread_status_idle":
                break
```

The thread ID is positional and `session_id` is a keyword argument. On `agent.message`, the loop prints only text blocks from `event.content`. On `session.thread_status_idle`, the agent is awaiting input, so the loop breaks. The stream doesn't replay earlier events, so anything the helper said before the connection opened must come from listing the thread's events.